The `limit` parameter on the Activity Feed of Anthropic's Compliance API sets the page size, and its maximum is 5,000. Cursor values, which a client takes from one response and passes on a later request to mark its position, are opaque strings that must not be parsed. Both constraints apply equally to window polling and to cursor-driven incremental reads.